**Q: Zoom SIP phone scopes. Is there a plain `sip_phone:write:sip_phone` with nothing after it?**

No. In the granular OAuth scopes reference of the partner-built Zoom plugin for Claude (anthropics/knowledge-work-plugins), every SIP Phone endpoint is listed only with a scope ending in `:admin` or `:master`. The four endpoints map as follows:

- Enable SIP phone: `sip_phone:write:sip_phone:admin` or `sip_phone:write:sip_phone:master`
- Update SIP phone: `sip_phone:update:sip_phone:admin` or `sip_phone:update:sip_phone:master`
- List SIP phones: `sip_phone:read:list_sip_phones:admin` or `sip_phone:read:list_sip_phones:master`
- Delete SIP phone: `sip_phone:delete:sip_phone:admin` or `sip_phone:delete:sip_phone:master`

Enabling a phone uses the `write` action, and listing is the one endpoint whose resource name is `list_sip_phones`.